**Reference card: header and Bedrock behaviour in `anthropic` Python SDK 1.x, with the edit each one needs**

This card is for developers moving a Python project from `anthropic` 0.x to 1.x. `AnthropicBedrock` and `AsyncAnthropicBedrock` are the SDK's synchronous and asynchronous clients for Amazon Bedrock.

| Situation | Behaviour on 1.x | Edit |
|---|---|---|
| Removing a header with `omit` | The name matches whatever its casing | None |
| A header value of type `bytes` | Raises an error (breaking change) | Call `.decode()` on it |
| One header name in two casings | The later entry replaces the earlier one | One comma-joined value, if both lines were relied on |
| Bedrock client built with no region configured | `ValueError` at construction | Supply `aws_region=` or `AWS_REGION` |
| Unknown event type in a Bedrock stream | Skipped | Depends on whether the code used it |

**Headers.** Case-insensitive matching rarely calls for work. The `bytes` row and the two-casings row are the only header cases to fix, and other header code can be left alone.

```python
client.with_options(default_headers={"X-Build": build_id.decode()})
```

Here `build_id` is a `bytes` object, and decoding turns it into a value that 1.x accepts.

**Region.** The 0.x releases handled a missing region with a warning and a fallback to `us-east-1`. That fallback is gone from both Bedrock classes.

**Streams.** On 0.x, a Bedrock event type that the SDK did not recognise was yielded to the caller. Version 1.x passes over it. Only one such event is known, the `amazon-bedrock-invocationMetrics` frame, so code that never consumed that frame loses nothing known.